**Q: What are people actually putting on a timer with Claude Code routines? I'd love some ideas before I set one up.**

When it introduced routines on April 14, 2026, Anthropic reported two common patterns among early users of scheduled routines, which are Claude Code automations that take a prompt and a cadence and run on that schedule.

The first is backlog management. Every night, the routine triages new issues, labels them, assigns them and posts a summary to Slack.

The second is docs drift. Once a week, the routine scans merged pull requests (PRs), flags docs that reference changed APIs and opens update PRs.

Nightly and weekly are two of the three cadences Anthropic named for scheduled routines, and hourly is the third.